**Q: Hi! Most of our customers activated fine under Enterprise Frontier Safeguards, but one shows `storage` as `inactive` no matter how often I refresh. What could make this one different?**

Check which terms your organization had when you marked that customer. In Enterprise Frontier Safeguards (EFS), `storage` is one of the features that a customer's approval covers. A mark made while you had only the zero data retention (ZDR) terms leaves `storage` set to `inactive`, and the customer's status can stay `pending` too.

If that matches, the customer has to be moved to EFS. The move ends their ZDR, so wait for your Anthropic account team's confirmation first.

For any other cause, ask your account team. A platform without one contacts the [Anthropic sales team](https://claude.com/contact-sales).